**Automatic re-reviews in Claude Code Review**

An automatic re-review is a later review that Claude Code Review, the managed service that reviews GitHub pull requests, starts without a comment command, for example after a push. It concentrates on what changed since the previous review of that pull request. It also posts fewer nits (minor issues worth fixing) and fewer pre-existing findings (bugs that were in the codebase before the pull request). This narrower focus applies to later reviews that start on their own; a review requested with `@claude review` covers the whole pull request.